Some states' Medicaid policy downloads with plain curl, a command-line HTTP client, and no login. The checklist `state-policy/STATES.md`, part of the fraud-detection skill in Anthropic's healthcare plugin, records three such cases organized in different ways. Monthly PDFs split by chapter on tmhp.com make up Texas's TMPPM provider manual. About 80 PDFs, one per service, are the 59G-4 coverage policies of Florida's AHCA. Handbooks split by specialty, A-200 through T-200, form the Chapter-200 set from Illinois HFS, whose index does not carry home- and community-based services (HCBS) waivers.